A `!` or a `BREAKING CHANGE:` footer in a commit to `anthropic-sdk-csharp` affects the next version number. It makes release-please, the tool driven by the repository's Conventional Commits, cut a major version of the `Anthropic` package, or a minor version for the pre-1.0 platform packages. The `CLAUDE.md` guide calls major bumps rare and a maintainer call. A small, technically-breaking change doesn't warrant one, and the contributor describes its compatibility impact in the PR instead.